A reasonably abstract tool set lets a Claude agent work automatically or collaboratively. The example social media video agent in Claude Academy's course on Claude with Google Cloud's Vertex AI has `bash`, `generate_image`, `text_to_speech` and `post_media`. Given "Create and post a video on Python programming", it handles everything on its own. Given "I want you to make a video on Python, but first I want to pick out an initial image for the video", it can generate a sample image, show it for approval, and create the video once the user confirms.